PR Steward, the Claude Ship agent that pushes fixes to GitHub pull requests (public beta, Team and Enterprise plans), also pays attention to the check from Claude Approvals, another Claude Ship agent. Where that check waits for something a commit can fix, such as open Code Review findings, PR Steward works on it. Where the check waits for people's approvals, PR Steward leaves it. A push from PR Steward can cause the Claude Approvals check to ask for approvals again.